The API's record of each active `wag` credential is what an operator saves before rolling back an upgrade of self-hosted Claude Managed Agents. These vault credentials belong to workload authorization grants (WAG), a beta feature. Once a record is saved, both that credential and its vault remain in place. The rule holds even when an error message says to delete the credential.